**Q: Okay, everything's configured on my new deployment of Anthropic's Long-Horizon Coding Agent demo. How do I actually kick off the first build?**

A: LEARNINGS.md in the archived anthropics/riv2025-long-horizon-coding-agent-demo repository gives this order for the first run:

1. Run `make reset`.
2. Create an issue on the target repo.
3. Add a 🚀 reaction from an account listed in the `AUTHORIZED_APPROVERS` repository variable.
4. Trigger the workflow, with `<N>` as the issue number:

```bash
gh workflow run "Agent Builder" --repo <GH_OWNER>/<GH_REPO> -f issue_number=<N>
```

Check `GITHUB_REPO` before step 1. LEARNINGS.md warns that `make reset` uses it to close issues and delete branches, and that its default targets the original deployment repo, so running it without an override would affect the wrong repository.